LEARNINGS.md in Anthropic's archived riv2025-long-horizon-coding-agent-demo gives an ordered checklist for a session that exits in under 30 seconds with the `agent-complete` label and no commits:

1. Confirm that `AWS_REGION` is correct in the runtime env, using `make get-runtime`.
2. Confirm that the GitHub token exists in Secrets Manager in the correct region.
3. Confirm that `PROJECT_ROOT=/app` is set so prompts can be found.
4. Look for a stale `agent_state.json` on EFS, and delete it manually if needed.
5. Check the CloudWatch log group `/aws/bedrock-agentcore/runtimes/<RUNTIME_ID>-DEFAULT`, where `<RUNTIME_ID>` is the AgentCore runtime ID.